An organization that wants to refuse a covered file upload in claude.ai before Claude stores it can have its own endpoint deny that upload. Anthropic announced this ability on December 4, 2026, and released it in beta. The feature is called file checks, and it is part of Inference hooks. The announcement appeared in the Claude changelog under the Security department.